**Q: When exactly does the Claude SDK's message thread helper count a streamed reply as received? My parser bails out once it finds the value it wants.**

The helper for message threads (a Claude API beta, header `message-threads-2026-08-12`) records the response when the stream gets to its `message_stop` event. Reading all the way through is therefore the normal path. A parser that quits sooner has to end the stream itself so the thread is free for the following turn:

- Python: exit the `with` block.
- TypeScript: exit the loop, or call `abort()`.
- Go: call `Close`.
- Java, Ruby, and PHP: call `close()`.
- C#: dispose of the enumerator, which happens when you leave `await foreach`.